**A failed MCP connection and localized reset times**

When an MCP server has failed to connect, the first option offered in VS Code is Reconnect, with Authenticate coming after it. Separately, a user who has not changed the time format setting from its default sees usage reset times in the display language VS Code is set to. Both behaviors came to the VS Code extension's MCP servers dialog and usage display with Claude Code 2.1.334.